# State table: sending system context while tool events are pending

A Claude Managed Agents (beta) session can go idle with the stop reason `requires_action`, which means it has tool events that your application still has to resolve. In that state, the makeup of your request decides whether a `system.message` gets in. All rows assume that the agent's primary model supports the event.

| Events in one request | Result during `requires_action` |
|---|---|
| `system.message` alone | Rejected until the pending tool events are resolved |
| `system.message` with a `user.message` | Rejected until the pending tool events are resolved, apart from the last row |
| Tool result event, then `system.message` | The required placement |
| `user.message`, then `system.message`, in a session with async tools | Can be accepted |

Async tools are tools that the agent calls from scripts it writes. The exception for them is narrow: it covers a `user.message` followed by a `system.message`, and it does not cover a `system.message` sent by itself.

The event has the same shape wherever it sits in the request. This Python dictionary is a complete system message:

```python
system_event = {
    "type": "system.message",
    "content": [
        {"type": "text", "text": "The user's current timezone is America/New_York."},
    ],
}
```

Its `content` list (`Content` in C# and Go) takes at least 1 and at most 1,000 text items. During the pause, put `system_event` after the tool result in the `events` list that you pass to `client.beta.sessions.events.send`. Once accepted, the privileged context holds for the accompanying turn and for all later turns of the session.